**How to trace where a statement came from in the sample `/pre-meeting` document**

The `/pre-meeting` skill of Anthropic's Claude for Financial Advisors plugin produces a client review prep document. Its fictional sample, about Jordan and Casey Miller, shows where provenance is recorded.

1. **Check the dates in the Data Note.** It lists every system with an as-of date. In the sample, the CRM and portfolio platform are as of 2026-09-25, meeting notes cover meetings through 8/02, and email runs through 9/25. The planning platform's plan was last updated 2026-05-14, and the portfolio analytics platform was run 2026-09-25.

2. **Confirm the basis of the numbers.** The same note names the analytics subject built from current holdings, the amount the figures were computed on along with any exclusions, and the reference model with its date.

3. **Read the citation after each relationship signal.** For a real client, Relationship Signals come from meeting notes (Zocks) and CRM notes fields, and each one is cited. The sample marks Casey's possible early-retirement package "(per meeting notes, 6/11)" and the new grandchild "(per CRM notes)".

4. **Attribute the three analytics reads to the right platform.** Volatility and risk drivers, stress test impact, and allocation versus the closest model come, on a real client, from the portfolio analytics and risk platform. They are folded in on the document's first pass.

5. **Keep the stress test's label.** The sample describes it as a hypothetical shock applied to current holdings, "not a forecast".